**Can thinking be switched off on Claude Fable 5.2 for trivial requests, or capped at a token count?**

Switching it off isn't possible. Claude Fable 5.2 uses adaptive thinking, which is always on and is the only thinking mode the model has. Adaptive means that the model itself decides how much to think.

A manually set token count is the approach of extended thinking, the `budget_tokens` mode on earlier Claude models. On Claude Fable 5.2, the control you have is the effort parameter, which steers thinking depth and, with it, latency and cost. Its default on the Claude API is `high` for this model, so choose an effort level for each workload when the simple ones don't need that much thinking.